**Q: All our work is tracked in Linear. Surely that's enough for Claude Cowork to write the sprint retro. Why bother with Slack too?**

Linear tickets tell only part of it. Tickets say what moved, and Slack says why, so the pair gives Claude Cowork the whole story. The Linear connector reads the closed cycle, including what was planned, shipped and carried over. The Slack connector pulls the team and on-call channels for context that tickets don't capture, such as the why-it-slipped or the 2am page. Since a retro is about reasons, combine these complementary sources in the prompt, for instance by asking Claude to read the just-closed Linear cycle along with two weeks of your team and on-call channels.